`requires_action`, as the value of `stop_reason.type` on a `session.status_idle` event, means that a Claude Managed Agents session (beta) is waiting on the user. One example is a call paused for approval. In Anthropic's `ant` CLI, such a call can be answered by attaching an interactive terminal to the session:

```sh
ant beta:sessions connect sesn_011CZkZAtmR3yMPDzynEDxu7
```

While a call waits for approval, the input line shows **Allow tool call?** with the choices **Yes**, **No**, and **No, and tell the agent why**.